`single_loop/` in the support-desk example of anthropics/single-agent-loop-kit holds the same agent as the starting router-and-subagents system, rebuilt as a single loop. The example's answer key describes it as one end state that follows the key's verdicts, not the only one. About a user's own result, the key says: "Yours can differ and still be right if the eval holds."